Pinned to Claude Mythos 5, a freight-routing copilot runs on Claude Models on Google Cloud (Google managed). Dispatchers add constraints mid-chat, such as a closed bridge. The operations lead now proposes a second deployment on Amazon Bedrock (bedrock-runtime) with the same model.

The constraints arrive as mid-conversation system messages, which are `role` `"system"` messages appended to `messages` in the Messages API. Claude Mythos 5 supports them on Claude Models on Google Cloud (Google managed) and on Microsoft Foundry (hosted on Anthropic). It is missing from the lists for Amazon Bedrock (bedrock-runtime), Claude Platform on AWS and Microsoft Foundry (hosted on Azure).

Keeping Claude Mythos 5 points to Microsoft Foundry (hosted on Anthropic) among these candidates. Keeping bedrock-runtime means changing models: Claude Mythos 5.1 and Claude Mythos 5.2 are listed there, through InvokeModel only. Where a model lacks support, the top-level `system` field is the other fallback.